A parcel-tracking bot checks several shipments at once. If one carrier lookup times out, the code skips that result, and it also starts its reply message with a short note before the remaining results. The Claude API rejects the request with this message:

```text
tool_use ids were found without tool_result blocks immediately after
```

A `tool_use` block is Claude's request to call a tool, and a `tool_result` block returns the outcome. The error has two causes: a `tool_result` is missing for some `tool_use` IDs, or `tool_result` is not the first content block in the user message. This bot triggers both. The fix is to return one `tool_result` for every `tool_use` block in the assistant response, including the lookup that timed out, and to put the `tool_result` blocks before any text.